A Claude API deployment request needs an agent in the form `{type: agent, id, version}` and an environment ID, and it can also attach a memory store. You can avoid copying IDs by hand. Writing `agent: ../agents/reviewer.md` yields the agent object, and `environment_id: ../environments/cloud.yaml` yields the ID. For the store, add an item under `resources` with `path: ../memory_stores/review-notes.yaml` and `access: read_write`. These paths go in the frontmatter of a deployment file, and `ant apply` (CLI 1.30.0 and up) resolves them.